Every connection between your network and Anthropic starts on your side when you run tools for Claude Managed Agents on your own infrastructure. Work is fetched, not pushed in: the worker process you operate asks for it by long-polling Anthropic's work queue, and at no point does Anthropic open a connection into your network. This outbound-only connectivity is how environments with `config.type: "self_hosted"`, called self-hosted sandboxes, operate.